Three situations turn a gate that rejects currently accepted input into one that needs the user's say. The handler for that input may also be used by a default install; there may be no option that admits the input again; or files in the target may name an older client that sent it. Claude treats such a gate like any other that alters behavior for a non-default configuration: it pauses, asks the user before including it, and delivers the patch with a `waiting-` name. The Claude Security plugin's attack-surface-analysis skill sets this out in Stage 1, Default Attack Surface Reduction.